**How long does a Claude message thread last? My users sometimes wander off for lunch mid-chat.**

A lunch break will outlast it. Message threads (beta, Messages API) keep a conversation on the server on a best-effort basis, and a thread expires 5 minutes after its last request. Each response that the API stores restarts those 5 minutes, so an active conversation can run much longer than 5 minutes in total. The API deletes the thread no more than 1 hour after its last use.

That 1 hour is the limit for deletion, not the time you have to continue. When your user returns after expiry, the continue request gets a 404 with `thread_not_found`, and you resend the full conversation from your own copy in a new create request.